Data exposed through MCP (Model Context Protocol) tools or resources counts as a security issue that should be reported, and so does a bypass of authentication or authorization in an MCP integration. A vulnerability in Claude.ai's MCP Connector belongs in the same group. These three examples make up the list of reportable issues under Scope in SECURITY.md, the security policy of the anthropics/claude-ai-mcp repository on GitHub.